**How to create your first profile in the openshell-policy quickstart**

In the openshell-policy quickstart of anthropics/claude-quickstarts, a profile describes one kind of agent. Its central file is the ceiling, a signed statement of the most network access that the agent's sessions may ever hold.

**Clear the demo copy first.** The demo's `make keys` copies `policy/` to `state/demo/`, and every `make` target works from that copy for as long as it exists. Remove `state/demo/` before writing your own profiles. `make check` and `make sign` announce when they are reading the copy, and they fail if `policy/` has changed since the copy was made. `agentpolicy status` prints the policy directory and ledger it used.

**Generate a signing key.** Do this on the policy owner's machine, not on the sandbox host. The command prints the entry to add to `policy/signers.yaml`.

```sh
agentpolicy ceiling keygen --key <file> --identity <you@corp>
```

**Write three files.** The profile needs `policy/profiles/<name>/ceiling.yaml`; a `task.md` holding one paragraph on what the agent does, which the Claude reviewer reads; and an empty `policy.yaml` containing `network_policies: {}`.

**Sign, then check, after every edit.**

```sh
make sign PROFILE=<name> KEY=<file> SIGNER=<you@corp>
make check
```

**Map an environment.** Each kind of agent gets a self-hosted environment of its own, and the operator ties it to the profile on the sandbox host:

```sh
agentpolicy environment set <env_id> <name>
```

An environment that nobody mapped gets no worker. The person who creates a session picks its environment, and with it the profile, so list the agents that the profile admits under `profiles.<name>.agents` in `agentpolicy.yaml`. Session and agent metadata play no part, because nothing in them is read.